**When the launch environment overrides `OTEL_RESOURCE_ATTRIBUTES`**

`OTEL_RESOURCE_ATTRIBUTES` in a settings file may be ignored in a Claude Code session that the Claude desktop app starts. A variable that is already set in the launch environment can take precedence over settings files, and the debug log can name a variable that was ignored. One known case involves third-party Desktop deployments: when such a deployment names an OTLP (OpenTelemetry protocol) endpoint in the environment it provides, that environment includes Desktop's own `OTEL_RESOURCE_ATTRIBUTES`.